Ten short calls billed at the lower rates stay at those rates when an eleventh call carries a 130,000-token prompt; only the eleventh pays more. It pays more even if 110,000 of its tokens come from the prompt cache, since cached tokens still count toward the 100,000-token threshold. This is how prompt-length pricing works on Claude Haiku 5.5 on Claude Platform: every request is judged alone, cache hits do not move an oversized request back to the lower prices, and earlier charges are left unchanged.